Money was tight when a logistics firm tuned its shipment status chatbot on the Claude API, so two ideas were cut before changes were tried in sets. A third was only timed on a single request, which showed seconds and nothing about quality. The engineer wonders whether these ideas are lost.

They get a turn late in a measured latency search, the staged comparison of many changes on an eval. The eval passes that remove each kept change from a chosen setup also add things in. Every change left out of the combinations (sets of changes switched on together) is added once, and so is every change that has not yet met the eval. An addition that helps joins the result. Because the result is now different, the check repeats once on the new version.